A research lab's systems administrator is looking at an empty configuration file. He wants to manage the lab's Anthropic organization with Terraform and needs the opening lines that say which add-on to fetch and which version to accept.

The README of the Anthropic Terraform provider, which is in public beta, has a getting-started configuration that answers this. It declares the provider under the name `anthropic` in a `required_providers` block, nested in the `terraform` block:

```hcl
terraform {
  required_providers {
    anthropic = {
      source  = "anthropics/anthropic"
      version = "~> 0.5.1"
    }
  }
}
```

The `source` value, `anthropics/anthropic`, is the provider's only official address, and it is what lets `terraform init` install the provider from the Terraform Registry. The `version` constraint in the README's example is `"~> 0.5.1"`. Below this declaration, the example continues with a `provider "anthropic"` block and an `anthropic_workspace` resource.